**Can I get at Warp's coding agent harness from a terminal or command line?**

Yes. Warp's Claude Marketplace listing says the company's coding agent harness is also available through two other routes: Warp's AI-native terminal and its Agent CLI, a command-line interface. The listing mainly presents Warp as an open platform for building and running cloud software factories, where specialized agents automate engineering workflows, and it adds the terminal and the Agent CLI as further ways to reach Warp's own harness. Within the factory platform itself, the listing says teams can use any model or agent harness.